# Troubleshooting blocked models in Claude Code

These symptoms come from two managed settings. `deniedModels` names models to block. `availableModelsMatch` set to `"exact"` limits each model ID in the `availableModels` allowlist to the version it names.

**A model is missing although its family is allowed.** Check `deniedModels`, which wins over the allowlist and also works when no allowlist exists. The settings below allow Opus and Sonnet yet block Opus 5.5 under any spelling, dated and provider-specific IDs included. Releases that no entry blocks remain permitted.

```json
{
  "availableModels": ["opus", "sonnet"],
  "deniedModels": ["claude-opus-5-5"]
}
```

A blocked model disappears from the `/model` picker, and `/model <name>` rejects it.

**The session started on a different model.** When `--model`, `ANTHROPIC_MODEL` or the `model` setting names a blocked model ID, Claude Code starts on the Default option. A hook or background request that names a model in `deniedModels`, for instance through an agent hook's `model` field, runs on the session's model.

**Default changed, or the session won't start.** If either key blocks the default model and no allowlist is enforced through `enforceAvailableModels`, Claude Code tries an unblocked version of the same family, then a permitted model in a lower-cost family (Sonnet, then Haiku), then the first `availableModels` entry naming a permitted model. When all three fail, a session on Default refuses to start, and the error names the key to fix.

**The block does nothing.** Confirm that the keys are in managed settings; anywhere else they are ignored with a warning. Confirm too that the client runs v2.1.283 or later, since earlier versions ignore both keys. Setting `requiredMinimumVersion` keeps those versions from starting.